**Q: A teammate archived a vault that our Claude Managed Agents scheduled deployment depends on. That archives the deployment too, I take it?**

It doesn't. When a vault (the store of third-party credentials) or the environment that a deployment needs is archived, the next run is recorded as failed and the deployment auto-pauses, so you can fix the problem and resume it. The same happens when a subagent is archived.

Auto-archiving happens in a different case: a scheduled deployment auto-archives if its own agent is archived or deleted. The difference matters because archiving a Claude Managed Agents deployment is terminal, while a paused deployment can be unpaused and resumes from its next occurrence.